**Teaching Claude a browser task by demonstration, by plan**

Someone who wants to show Claude a task by performing it has a different route depending on the plan. Users on Pro, Max, Ultra, or Team plans record a skill in Claude for Mac. Users in an Enterprise organization that still has the classic side panel of the Claude in Chrome extension can use its record-a-workflow feature. That feature is missing from the Cowork side panel, and once the panel runs as a Claude Cowork session, returning to the classic panel isn't possible.